An IT administrator at a design agency expects that once personal plugins are stopped from approving tool calls in Claude Code, a human will see every permission question. Then she finds a designer whose questions are being answered automatically by a hook in his own settings.

The built-in `sec-default` mod can hold an ask, meaning that it keeps a person's plugin from turning a permission question into an allow. A held ask is still an ask, though, so whatever answers asks for the person answers this one too. That includes a classic `PermissionRequest` hook of theirs, the kind configured in settings.

The control for those hooks is `allowManagedHooksOnly`, not `sec-default`. She should also know a second limit: the hold does not reach a session where `sec-default` is not seated at all.